Two tool calls need an answer at the moment a slow job ends and Claude has been idle for it on the Claude Messages API. One is the original call, which so far has only a `status: "running"` result and now receives a second result with the outcome. The other is the call that Claude made because it had nothing left to do. The application's next request adds both results to `messages`. In the async tools feature, that other call is to the wait tool, `wait`.